"Where do I put the function that runs the script?" asks Tomás, a backend developer at a freight company. He wants Claude to crunch shipment numbers through the Messages API, and he has stubbed out a handler and a routine that returns results to Claude.

Both stubs can be deleted. Code execution is a server tool, which means a tool that runs on Anthropic's infrastructure. Claude writes Python and runs it in a container on Anthropic's side, so Tomás writes no handler for it, and his code sends back no `tool_result`.

His part is to declare the tool in his Python program and pass it in the request as `tools=TOOLS`:

```python
TOOLS = [{"type": "code_execution_20260120", "name": "code_execution"}]
```

One follow-up can still fall to him. If a long-running turn comes back with a `stop_reason` of `pause_turn`, he returns the response's content as an assistant message, with the same tools.